Plumbers using a parts-lookup assistant ask about a valve, crawl under a sink, and return anywhere from two to thirty minutes later. The developer goes looking for a setting that would hold the server-side conversation for the length of a job.

No such setting exists for message threads, the beta Claude Messages API feature (header `message-threads-2026-08-12`) that lets later turns send only new messages. The API picks the thread's lifetime each time it stores a response, and the developer can't set it. The figure to plan around is 5 minutes after the last stored response. The API might choose a longer time, at most 1 hour, and that choice might differ from one response to the next, so it shouldn't be relied on. A thread might also end before 5 minutes pass. The assistant keeps the full history itself and replays it in a new create request when `thread_not_found` comes back.